**My Ruby weather bot just answered for San Francisco. How do I slip in "check Boston too" before Claude's loop resumes?**

Call `feed_messages` on the beta tool runner from Anthropic's Ruby SDK. It injects follow-up messages before the loop continues. The method takes a splat, so pass the message hash directly as an argument without wrapping it in an array:

```ruby
message = runner.next_message
runner.feed_messages({role: "user", content: "Also check Boston."})
runner.run_until_finished
```

Where you call it matters. Between `next_message` calls, as above, it doesn't take over the message history. Called from inside an `each_message` or `each_streaming` block, it does.